**What happens in Superpowers if fix after fix doesn't work?**

The debugging methodology in the Superpowers plugin for Claude Code has a safeguard for that situation. Once three fix attempts have failed, it triggers an architectural review. The threshold is three failed attempts, and the response is a look at the architecture. This safeguard sits on top of the plugin's four debugging phases, which are root cause investigation, pattern analysis, hypothesis testing and implementation, and which already require the root cause to be investigated before any fix is tried.